**Q: What comes back after I create a federation issuer in the Claude API, and how closely does the URL I registered need to match my tokens?**

The beta endpoint `POST /v1/organizations/federation_issuers` returns a `BetaFederationIssuer` object. It records an external identity provider that your organization trusts for the RFC 7523 jwt-bearer grant. Its `type` is `"federation_issuer"`, and its `id` is a tagged ID. An abridged response looks like this:

```json
{
  "id": "fdis_01SDCCSbTxrXDpWc1phhtcfK",
  "type": "federation_issuer",
  "issuer_url": "https://token.actions.githubusercontent.com",
  "name": "github-actions"
}
```

The match has to be exact: the incoming JWT's `iss` claim must equal `issuer_url`. Copy the value from a real token's `iss` claim when you register the issuer.